**Directory mods: conditions for counting as the organization's**

A directory mod is a Claude Code mod (a plugin that runs code inside Claude Code) stored in a directory on the user's machine. It counts as the organization's only when all three conditions hold:

- Managed `enabledPlugins` sets the mod's plugin to `true`.
- Managed settings name the plugin's marketplace as a directory by absolute path. An `extraKnownMarketplaces` entry does this and registers the marketplace for the user too.
- The marketplace lists the plugin by a relative path, so Claude Code loads it in place.

```json
{
  "extraKnownMarketplaces": {
    "acme-tools": {
      "source": { "source": "directory", "path": "/opt/acme/claude-plugins" }
    }
  },
  "enabledPlugins": { "acme-guard@acme-tools": true }
}
```